**Q: I suspect a small, carefully chosen group of interviewees beats a giant contact list. Does Anthropic's Founder's Playbook back that up?**

It backs the emphasis on precision. The guide says what you learn from potential users depends on two things: the quality of your questions and whether you pose them to the right people. It rates a precise target profile as "infinitely more valuable than a long contact list." The profile should specify the job titles, company types, team structures, and seniority levels most likely to feel the problem acutely. Next, find where those people can actually be reached, such as communities, events, LinkedIn groups, and Slack workspaces. Then prioritize outreach according to how close each person is to the problem.